A wall display in the IT room of a museum scrolls raw JSON whenever someone records a statement about a security setting, and nobody reads it. The developer wants each line to answer three questions: which setting, what happened, and where things stand.

Security posture activities from the Claude Platform Compliance API Activity Feed, of type `org_security_control_attestation_updated`, have a field for each question:

```json
{
  "control": "directory_sync_enabled",
  "action": "attested",
  "status": "accepted_risk"
}
```

`control` gives the name of the security control, meaning one recommended setting or practice. `action` reports what happened to the control's attestation, which is a person's recorded statement about that control. `status` carries the value of the attestation.

The display can therefore print the three in order. Its labels should make clear that `action` concerns the attestation, so a line is read as a change to someone's statement about the control.